**Prompt injection and speed with page-structure access**

*Since the browser use tool reads the accessibility tree, I figure injection and misread screenshots are desktop-only problems. Right?*

That assumption is wrong. The general agent limitations of Claude's computer use tool, which controls a whole desktop, carry over to the browser use tool (`browser_toolset_20260801`). There are three: latency, vision accuracy and prompt-injection risk. Structure access doesn't remove the visual side, because the browser toolset also works through screenshots and viewport coordinates. Nor does it make page content safe: everything a live webpage supplies is untrusted input, and the actions taken in your browser can have real effects. Plan for all three limitations in a browser agent just as you would in a desktop agent.